**Q: I'm new to OAuth and building a small browser demo for Zoom Team Chat. Can I just paste the code and token in by hand to save time?**

The Zoom plugin's team-chat skill advises against relying on manual steps. The skill, in the partner-built Zoom plugin within Anthropic's knowledge-work-plugins repository, says browser demos should complete OAuth end-to-end in the app to avoid copy/paste mistakes. It gives the sequence as:

```
state verify -> callback -> code exchange -> token store
```

In practice, your demo verifies the state, handles the callback, exchanges the code for a token, and stores that token itself. While wiring this up, keep Zoom's two URLs apart: authorization uses `https://zoom.us/oauth/authorize`, and the token step uses `https://zoom.us/oauth/token`.